**Q: Dependency upgrades are frozen until next quarter, and our Anthropic Go package has no constant for Claude Sonnet 5.6. Are we locked out of it?**

You can call it now. A model's string id works on every version of the Claude API Go SDK, whether or not that release includes a typed `anthropic.ModelClaude*` constant for the model. Since `anthropic.Model` is an alias for `string`, set `Model: "claude-sonnet-5-6"` in `anthropic.MessageNewParams` and send the request as usual.

The missing name reflects timing: the typed constants lag model launches, and some releases carry them only for previous-generation models. When the freeze ends, don't take for granted that the upgrade adds the constant. Check the SDK release notes before assuming that one exists for a current model.